Sam restructured the system prompt of his recipe-planning agent so the fixed instructions could be reused from the prompt cache. His only check so far is timing runs with a stopwatch, which tells him little about what was cached.

The Claude Agent SDK reports cache usage directly. Each result message carries two fields for tracking prompt cache tokens: `cache_creation_input_tokens` and `cache_read_input_tokens`. Sam can log both from the result messages of successive runs and compare them.

His restructuring, in the TypeScript Agent SDK, was passing a custom `systemPrompt` as an array with the `SYSTEM_PROMPT_DYNAMIC_BOUNDARY` marker between the fixed instructions and the per-request details, which gives each part its own cache breakpoint. That array form isn't in the Python SDK, and it requires Claude Code v2.1.334 or later outside the Claude API and Claude Platform on AWS, or with pre-release capabilities off.